Kofi is wrapping a third-party calendar API in a Model Context Protocol (MCP) server that runs over HTTP. His plan looks convenient: the user's app hands over the calendar provider's own token, and his server forwards it unchanged to the calendar API.

The MCP authorization specification, version 2026-07-28, rules that design out on both ends. On the client side, an MCP client MUST NOT send an MCP server any token except one issued by that MCP server's authorization server, the component that issues access tokens for use at the server. On the server side, an MCP server MUST accept only tokens that are valid for its own resources, and it MUST NOT accept or transit (pass along) any other token.

A token meant for the calendar API falls outside that rule. Kofi's server has to refuse it and admit only tokens valid for use with its own resources.